**Q: Thought MCP tunnels were generally available. Can I just start calling them from the API?**

They aren't generally available. MCP tunnels on Claude Platform, which let Claude reach Model Context Protocol servers in a private network, have research preview status on the Claude API. You can ask for access through the request form at https://claude.com/form/mcp-tunnels. The feature's beta header is:

```
mcp-client-2026-11-21
```

Note one data-handling limit before you commit to the design: MCP tunnels are not eligible for zero data retention (ZDR). So the things to record are the research preview status, the access form, the `mcp-client-2026-11-21` header, and the lack of ZDR eligibility.